**Created an MCP tunnel in the Claude Console. It's missing from the agent's MCP server picker. Why?**

Check whether the tunnel has an active CA certificate. Anthropic verifies the inner TLS connection to your proxy, which is part of the tunnel stack in your network, against the certificate authority (CA) certificates registered on that tunnel. With none active, the tunnel cannot accept connections, and it stays out of the agent MCP server picker until you register one.

In the manual flow, you generate the CA certificate and add it in the **Certificates** section of the tunnel's detail page. With programmatic access, the stack generates the CA and registers its public certificate automatically. This applies to MCP tunnels on Claude Platform, currently in research preview.